Reproduce, isolate, diagnose, fix: those four steps form a systematic route through a software problem such as users getting 500 errors on a checkout page. An engineer begins by writing a plain description of the trouble right after a slash command. The engineering plugin in Anthropic's `anthropics/knowledge-work-plugins` repository provides that structured session under the command name `/debug`.